**Returning a user's yes or no in Python**

After a user answers an approval prompt, a Python Claude Agent SDK `can_use_tool` callback has to report the outcome. Blocking the tool and giving Claude a message to read is done with `PermissionResultDeny`. Letting the tool run, on the input as Claude sent it or as the callback changed it, is done with `PermissionResultAllow` and its `updated_input` argument. The module `claude_agent_sdk.types` provides these two classes and `ToolPermissionContext`, the type of the callback's `context` argument.

```python
from claude_agent_sdk.types import PermissionResultAllow, PermissionResultDeny


async def can_use_tool(tool_name, input_data, context):
    print(f"Tool: {tool_name}")
    if input("Allow this action? (y/n): ").lower() != "y":
        return PermissionResultDeny(message="User denied this action")
    return PermissionResultAllow(updated_input=input_data)
```